**Security posture activity to OCSF: where do the IDs and the event type go?**

Four fields of a Compliance API Security posture activity are copied verbatim on every event under the mapping to the Open Cybersecurity Schema Framework (OCSF) 1.6.0. The activity's `id` goes to `metadata.uid`, `type` goes to `metadata.event_code`, and `organization_uuid` goes to `metadata.tenant_uid`. The other organization identifier, `organization_id`, lands in `unmapped.organization_id`. None of the four is reformatted. This excerpt uses sample values:

```json
{
  "metadata": {
    "uid": "activity_01Kp5RvNd8Wc3TgMy6BxQf4Z",
    "event_code": "org_security_control_attestation_updated",
    "tenant_uid": "91012d09-e48b-438e-a489-1bebfd8fa6f9"
  },
  "unmapped": {
    "organization_id": "org_01JuY4bkwkH1x4PodBJaWmh2"
  }
}
```